**Q: I resent my Claude Tag Bundle's plugin IDs in a new order, but the list reads back in the old order. What did I miss?**

Nothing. Update Bundle Plugins in the Claude Tag API (beta, Claude Enterprise only) can't reorder plugins. The plugins you keep stay in their existing order, wherever you place them in `plugin_ids`. Added plugins, meaning those the Bundle doesn't already hold, follow the kept ones in the order you sent them.

For example, say the Bundle holds plugins A and B, in that order, and you send D, B, C, A. If the additions are accepted, the Bundle ends up with A, B, D, C.